# Worked example: reading an unfinished asset-comps run

The asset-comps skill in Anthropic's anthropics/life-sciences repository saves its state in waypoint files. Three of them show how far a run has come.

Start with `progress.json`, the required loop-control file written after every phase or revision. If it shows `"complete": false` and `"output_file": null`, the run is still under way, and `current_phase` names the phase. A finished run shows `"complete": true`, `"output_file": "competitive_map.md"` and `"current_phase": "synthesis"`. The fourth field, `iteration_notes`, logs what each phase did and the choices made. The skill tells Claude to extend that log at each write and never to drop or replace earlier text.

Next open `enumeration.json`. Every competitor there has a numeric `threat_level` and one `category`: `same_target`, `target_specific_soc`, `baseline_soc`, `adjacent_mechanism`, `other_pipeline` or `withdrawn_failed`. Code names, brand names and a regional partner's name appear under `aliases`.

Then check the `coverage` object in `findings.json`:

```json
"coverage": {
  "level_1_researched": 5,
  "level_1_total": 5,
  "level_2_researched": 8,
  "level_2_total": 10,
  "gaps": ["drug X - missing efficacy data"]
}
```

With these sample values, all 5 level 1 competitors are researched, and 8 of the 10 level 2 competitors are, which leaves 2. One gap is listed, the missing efficacy data for drug X. The counts cover levels 1 and 2 only.

Finally, read `anomaly_flags` in both `enumeration.json` and `findings.json`. Each flag states "what failed or couldn't be found, and why it matters".